**Testing whether 18 months is enough**

Whether a fundraising campaign fits into 18 months is a question about time, and a gift pyramid (the donations needed at each tier) is only a snapshot. In the Claude app, Claude can add the time dimension by laying out, tier by tier, the typical months from first real conversation to close, so the schedule can be judged against the current pipeline. The user obtains this by asking Claude to turn the pyramid into a cultivation timeline.